`model_access` is an optional array on the `org_model_default_updated` activity in the Claude Compliance API feed (`GET /v1/compliance/activities`). It lists the per-model access overrides set for the principal, which is the organization or role that the default applies to. The array is absent when no overrides are configured. Each entry has `api_name`, the model the decision applies to, and `enabled`, a boolean for whether members with this principal may select the model. An optional `max_effort_level` gives the highest effort level members may select for that model, when capped.